Get Spend Limit Increase Request, a beta organization endpoint of the Claude API, can be called from a shell with curl:

```bash
curl https://api.anthropic.com/v1/organizations/spend_limit_increase_requests/$SPEND_LIMIT_INCREASE_REQUEST_ID \
    -H 'anthropic-version: 2026-10-21' \
    -H "Authorization: Bearer $ANTHROPIC_API_KEY"
```

The variable `$SPEND_LIMIT_INCREASE_REQUEST_ID` supplies the ID of the request to retrieve. The API key, held in `$ANTHROPIC_API_KEY`, travels as a Bearer token in the `Authorization` header.